**`CLAUDE_CODE_RETRY_WATCHDOG_USAGE_LIMIT_RECHECK_MS`**

`CLAUDE_CODE_RETRY_WATCHDOG_USAGE_LIMIT_RECHECK_MS` works with Claude Code's unattended retry mode, which is the mode named by `CLAUDE_CODE_RETRY_WATCHDOG`. Its purpose is to let that mode notice when a usage limit has been lifted ahead of its reset. Claude Code 2.1.305 added the variable in its release of October 20, 2026.